**`weather-week.md` in anthropics/oncall-kit**

`examples/run1-webshop/weather-week.md` is a file in Anthropic's GitHub repository anthropics/oncall-kit. It is labeled a fictional example artifact and holds an excerpt from a cycle log: one week of a checkout "weather" routine at a made-up web shop. The weather routine is a recurring job that sums up system health for the on-call channel. Entries run from Tuesday to Friday, and each one records whether the routine posted a status update or skipped it, along with the trigger or reason.